Amazon Bedrock (bedrock-runtime) pairs the browser use tool with two of the three Claude Mythos versions. Claude Mythos 5.2 and Claude Mythos 5.1 are supported through the Messages API, while Claude Mythos 5 is missing from that platform's list. The browser use tool is the client toolset with which Claude reads and acts on webpages in your application's browser. Amazon Bedrock, which is listed as a separate platform, has a different set: Claude Mythos 5.1 and Claude Mythos 5, without Claude Mythos 5.2.